**Tracing a Managed Agents custom tool that your code runs**

When your process executes a custom tool for a Claude Managed Agents session, the tool gets whatever span you create for it. Copying the SDK's convention keeps dashboards consistent. In this Python example, `tracer` is your OpenTelemetry tracer, `call` is an `agent.custom_tool_use` event, and `get_latest_version` is your tool function:

```python
with tracer.start_as_current_span(
    f"run_tool {call.name}",
    attributes={
        "gen_ai.operation.name": "execute_tool",
        "gen_ai.tool.name": call.name,
        "gen_ai.tool.call.id": call.id,
        "anthropic.session.id": session.id,
    },
):
    output = get_latest_version(**call.input)
```

To skip the manual span, let the `client.beta.sessions.events.tool_runner()` helper execute tools; it emits `anthropic.custom_tool_use <name>` spans with the same attributes. These beta conventions may change between versions.